**From a server command to Claude's final answer: order of steps in Python**

Getting a finished reply from `claude-opus-5-6` that can draw on a local stdio Model Context Protocol (MCP) server takes five steps. Describe the server with `StdioServerParameters`. Open its streams and wrap them in a `ClientSession`. Initialize that session and request its tools. Build the Anthropic SDK's tool runner with every tool passed through `async_mcp_tool`. Finally, await `runner.until_done()`. Install the helpers with `pip install "anthropic[mcp]"` on Python 3.10 or later.

```python
from anthropic.lib.tools.mcp import async_mcp_tool
from mcp import ClientSession
from mcp.client.stdio import StdioServerParameters, stdio_client

client = AsyncAnthropic()


async def ask(question: str) -> None:
    params = StdioServerParameters(command="mcp-server")
    async with stdio_client(params) as (read, write):
        async with ClientSession(read, write) as mcp_client:
            await mcp_client.initialize()
            tools_result = await mcp_client.list_tools()
            runner = client.beta.messages.tool_runner(
                model="claude-opus-5-6",
                max_tokens=1024,
                messages=[{"role": "user", "content": question}],
                tools=[async_mcp_tool(t, mcp_client) for t in tools_result.tools],
            )
            print(await runner.until_done())
```